**Gradual buildup or one heavy step?**

Before trimming a Claude agent's context, find out where the volume comes from. If it grows a little with each of many turns, context editing or compaction fits. If it arrives all at once, as when a single stage reads a pile of web pages to produce a short summary, that stage can be delegated. The test is whether the model making the final call can judge well without those pages. When it can, the lever is a subagent, which may run on a cheaper model.